# How to start learning with Claude Academy

Claude Academy is Anthropic's set of use cases, tutorials, and courses for learning to apply AI effectively and safely. Anthropic intends it both for individuals using AI day to day and for leaders driving organizational transformation. These steps reflect what Anthropic described on August 20, 2026.

1. **Open it.** Go directly to academy.claude.com, or choose the "Learn more" tab in your Claude profile menu.

2. **Look at the recommendations.** Claude Academy suggests courses based on your areas of interest and the learning you have already completed.

3. **Install the Claude Academy Skill if you want suggestions from Claude.** With the Skill installed, Claude can recommend Claude Academy courses or learning paths based on how you work.

4. **Practice as you go.** One of Anthropic's design principles is "learning takes effort." The materials encourage you to work with Claude during the lesson, and the exercises encourage reflection and experimentation so you can discover what works best for you. Anthropic said in August 2026 that it believed the experience at that time was the most rigid it would ever be, and that with Claude it would be able to deliver very personalized activities and exercises at a scale not possible before.

5. **Track your progress.** Course completion and badges are tracked in Claude Academy.

6. **Apply the skill to other subjects.** Anthropic says that learning to use AI effectively helps individuals and organizations upskill on virtually any topic. When an explanation is dense, ask Claude to draw a diagram of it. You can also prompt for a Socratic discussion or an interactive explainer.